**Q: My Claude Code mod does its own work that I'd like to track. Can it report into the OpenTelemetry collector we already use, and what do the records show up as?**

Yes. Claude Code 2.1.333, released on November 30, 2026, added the ability for a mod to send its own records to your OpenTelemetry collector. The records arrive under the name `claude_code.plugin_event`, so that is the name to search or filter on in the collector's data.

The ability was given to any mod, which includes one that you write yourself. A mod here means the code in a plugin that hooks Claude Code's events and uses its `$` calls. Check `claude --version` to confirm you are on 2.1.333 or later.